**A finished migration that the user never hears about**

A database migration and an index rebuild both run as async tool calls on the Claude API. The migration finishes, Claude writes up the outcome, and it then calls `wait` for the rebuild. An application that displays only `text` blocks may have nothing to show. The write-up came ahead of a tool call, and some models can return such text in another block type. That type is the `thinking` block, and on those models it is empty while `thinking.display` is at its default.